Keeping Anthropic credentials away from unofficial code starts with one line of Terraform. A provider can use the credentials that it runs with, which means that a look-alike plugin pulled from a different address could read them. For managing Claude Platform resources, exactly one address is official. The beta Anthropic Terraform provider is published as `anthropics/anthropic`, and that string belongs in the `source` field of the `anthropic` entry under `required_providers`:

```hcl
anthropic = {
  source = "anthropics/anthropic"
}
```